On Claude Opus 5.5 with an API key or a Claude subscription, changing effort keeps the prompt cache, and a new effort level sent to a running TypeScript Agent SDK session should be expected on the next turn. In setups where the cache isn't kept this way, the level takes hold earlier, at the next call Claude Code makes to the model. Either way it is in place by the next turn. The setting is `effortLevel`, passed to `applyFlagSettings()` in streaming input mode.